`read:analytics` is a scope on Enterprise Admin API keys, which are created in claude.ai. A key holding it works with the Claude Enterprise Analytics API and also with the Usage and Cost Analytics API. The scope does not extend to Admin API endpoints such as those for members and invites. An Enterprise Admin API key needs other scopes to call those.